**Self-sorting AI governance**

A governance model in which no employee needs to ask which process applies was what Jamf built to accompany its Claude Enterprise rollout, instead of a gate that slows adoption to a crawl. The complexity of a use case determines which of three paths it follows, while the principles on documentation, acceptable use and data security stay the same for all. Nick Benyo, a Principal Solutions Architect on the Enterprise AI and Automation team, developed the approach, which is called "One Framework, Three Roads."